**Q: Is a model older than Claude Sonnet 4 too old to jump straight to Claude Sonnet 5.6? We have a legacy tool on 3.7.**

It isn't. Claude Sonnet 3.7, like any Sonnet model before Claude Sonnet 4, follows the Claude Sonnet 4 migration steps. Under those steps, thinking is always on in Claude Sonnet 5.6, and thinking budgets, sampling parameters, prefill and forced tool use return errors.

Check what the tool is built on, though. Those steps apply to Messages API code. If the tool is an agent on Claude Managed Agents, use the separate steps that Claude Managed Agents has for moving an agent to a new model.